# Self-Check: Setting Up Claude API Federation Rules for AWS

Workload Identity Federation (WIF) lets AWS workloads authenticate to the Claude API by exchanging an OIDC identity token. EKS pods can present a Kubernetes-projected token, and any workload with AWS credentials can present a token from AWS STS. Answer each question before reading on.

**1. A colleague wants to script the EKS setup. Is the Console wizard the only route?**
It isn't. The wizard, reached through **Connect workload** and the **AWS** tile on the Workload identity page (`platform.claude.com/keys/workload-identity`), registers the federation issuer and creates both the service account and the federation rule. Those values can go to the Admin API instead.

**2. Apart from `match`, which fields does an EKS federation rule carry?**
There are six: `name`, `issuer_id` (`fdis_...`), `target`, `workspace_id` (`wrkspc_...`), `oauth_scope` and `token_lifetime_seconds`. Sample values for the last two are `"workspace:developer"` and 3600.

**3. What does `target` look like?**

```json
"target": { "type": "service_account", "service_account_id": "svac_..." }
```

**4. One Lambda function uses STS tokens, and its rule has `subject_prefix: "arn:aws:iam::123456789012:role/*"`. What is wrong?**
The wildcard covers each IAM role in account `123456789012`, so a principal that can assume any one of them can obtain a federated Anthropic token. The rule should name the function's role in full, following `arn:aws:iam::<account>:role/<role-name>`, without the trailing `*`.

**5. How can that rule guard against a mistake in its prefix?**
Add a CEL `condition` that pins the account ID. It matches the `aws_account` field found in the token's `https://sts.amazonaws.com/` claim and acts as a second check beside `subject_prefix`.